**We have Claude API tracing on. Is there any reason to add SDK tracing too?**

*Our admin added a destination in the Claude Console, so I assumed we were done.*

There is, if you want to see the things that OpenTelemetry API tracing leaves out. Only SDK tracing, which produces spans from the Anthropic SDK, captures the following:

- client tools that the tool runner runs
- tools in a self-hosted sandbox
- other requests from the SDK, such as uploading files

If your application does any of these, they will be missing from a setup that has API tracing alone. You add SDK tracing in code by registering a tracer provider. Running it alongside API tracing puts both sets of spans for a request into one trace.